**Monitor's WebSocket watch and Bash permission rules**

Monitor's WebSocket watch in Claude Code follows a permission rule that applies to every Bash command. Claude Code 2.1.319 (November 6, 2026) introduced this behavior. When that rule is a deny, the watch is refused. When it is an ask rule, the user gets the permission prompt, and three things no longer skip it: an allow on Monitor, bypass mode, and auto mode.